**Q: Sometimes I want to show one result in detail and sometimes several side by side. Two tools or one?**

One tool, according to Anthropic's `build-mcp-app` skill in the `mcp-server-dev` plugin. For MCP apps (MCP servers whose tools render widgets inline in chat), the skill recommends forking the layout by item count, not by tool count. Build a single tool that accepts `items[]` and let the widget choose its layout from the length of that array: `items.length === 1` gets a detail view, and more than one item gets a carousel. The skill gives two reasons for this design. It keeps the server schema simple, and it lets Claude decide the number of items naturally.